An engineering manager at a health-app startup is willing to pay more if the security check on pull requests finishes sooner without a change of model.

The Claude Security plugin's GitHub Action offers the input `fast_mode`, which is `false` by default. Setting it to `true` turns on fast mode: the same model, faster, at about twice the price per token.

```yaml
        with:
          fast_mode: true
```

Three parties must allow it: the provider, the model (such as Fable 5.2 on the Claude API) and the organization's admin. Otherwise the log warns and the scan runs at standard speed. Behind a model gateway, or on a model that has lost fast mode, the setting can fail the scan. In a workflow with the two jobs of Anthropic's sample, `true` also runs the second job's session fast.